**Design note: shipping a custom language server in a Claude Code plugin**

*Purpose.* An LSP server gives Claude diagnostics and code navigation for a language. Writing one into a plugin makes sense when no official code intelligence plugin covers the language. Where one does, installing it is the recommended route.

*Where to declare it.* The default location is `.lsp.json` at the plugin root. The plugin manifest offers a second place, the `lspServers` key, whose value can be an inline server map, a path to a JSON file, or an array of those. The two places combine: manifest servers add to the ones in `.lsp.json`, and when both define the same name, the manifest definition replaces the other.

*Which extensions to claim.* Claude Code gives every file extension a single server. If two enabled servers claim one extension, whether they come from this plugin or from two plugins, the first registered handles those files. The other isn't used for them, and the `/plugin` **Errors** tab warns `LSP server "<name>" is not used for <ext> files`. A plugin with several servers should give each its own extensions.

*Output discipline.* Claude Code treats the server's stdout as protocol messages only, so all logging goes to stderr. Message headers may reach 64 KiB and a message body 32 MiB.

*Failure accounting.* Exceeding either size, or writing non-protocol output to stdout, makes Claude Code disconnect the server. The disconnect counts as a crash for the `restartOnCrash` and `maxRestarts` settings. Running with `--debug` records an error that names the cause in the debug log.